**Self-nomination on the MCP contributor ladder**

Self-nomination is one of two ways to be put forward for a role on the Model Context Protocol (MCP) contributor ladder, the project's set of contributor roles. The other way is nomination by a sponsor. Self-nomination does not remove the sponsorship requirement: a self-nominee still needs the sponsors the role calls for. Someone who nominates themselves for Maintainer, for example, must still have 1 Maintainer or Core Maintainer as sponsor.